**Architecture review tomorrow: we plan to host our agent on Claude Managed Agents and limit spend with task budgets. Does that combination work?**

It doesn't. Task budgets, the advisory token allowance Claude paces itself against over an agentic loop, aren't available in Claude Managed Agents. The tool for capping spend there is session budgets, so put those in your design instead. A Managed Agents budget amount is expressed in cents, so "500" means $5.

Claude Code and Cowork don't offer task budgets either. The feature is a beta of the Messages API: it is set in `output_config.task_budget`, needs the `task-budgets-2026-03-13` beta header, and works only on supported models such as Claude Opus 5.6.